An observability engineer, Priyanka, sees her storage bill climbing after her company began exporting telemetry from Claude Code. The biggest records are those carrying long text such as model replies and tool output.

Claude Code v2.1.214 or later caps that text with `CLAUDE_CODE_OTEL_CONTENT_MAX_LENGTH`. The variable sets the maximum length of content-bearing OpenTelemetry attributes: model responses, tool content, system prompts, and raw API bodies. Length is counted in UTF-16 code units and includes the truncation marker. The default is 61440 (60 KB). Lowering it cuts telemetry volume, so Priyanka picks a smaller number:

```json
{
  "env": {
    "CLAUDE_CODE_OTEL_CONTENT_MAX_LENGTH": "16384"
  }
}
```

OpenTelemetry monitoring reads its variables once at startup, so she relaunches `claude` afterward. Raising the limit is appropriate only if the telemetry backend accepts attribute values larger than 64 KB.